Four Opus models, three Sonnet models, and a single Haiku model can act on webpages in an application-run browser. On the Sonnet side these are `claude-sonnet-5`, `claude-sonnet-5-5`, and `claude-sonnet-5-6`. The Haiku model is `claude-haiku-5-5`. For Opus, the choices are `claude-opus-4-8`, `claude-opus-5`, `claude-opus-5-5`, and `claude-opus-5-6`. Within those three Claude model lines, that is the full list for the browser use tool, whose Messages API tool type is `browser_toolset_20260801`.